**An old chat in one of my projects is well past our 30-day retention. Why is it still there?**

If the device runs Claude Desktop on third-party (3P) version 20.10192.0 or later, that is expected. Automatic deletion of idle sessions treats a project as a unit: its chats and tasks stay until nobody has used the project for the retention period. After that, the app deletes them and keeps the project itself.

The two periods still apply separately. `chatSessionRetentionDays` governs the project's chats and `taskSessionRetentionDays` governs its tasks, so the chats can be deleted before the tasks.

Versions before 20.10192.0 behave differently. They delete each chat and task by its own idle time, even when the project is in use.